**Q: SSH connection is up, but Claude can't run Claude Science code on the server. What now?**

Try two fixes, in this order. First, update the Claude desktop app. If Claude still can't run Claude Science code on the machine you connected over SSH, also turn on **Let Claude Science run code on this computer**. That switch is in the desktop app: go to **Science** in the sidebar and look under **Your computer**.

The name of the switch can suggest that your analysis will move to your laptop or desktop, but that isn't what happens here. With the setting on, the code still runs on the machine you connected over SSH.